**How do teammates get my repo-specific Claude Code skill?**

Make it a project skill and commit it. A project skill is a folder with a `SKILL.md` instruction file stored inside the repository at `.claude/skills/<skill-name>/SKILL.md`. For a skill called `deploy`, that is:

```text
.claude/skills/deploy/SKILL.md
```

Claude Code loads it in sessions running in that repository. The commit is the sharing step: until the folder is checked in, it exists only in your working copy, and once it is committed your team gets the skill too. Don't confuse this path with `~/.claude/skills/`, which has a leading `~/`. That one is the personal location, covering your own projects on your own machine.